**Q: Our storage layer normalizes saved turns a little, like tidying tool-call arguments. It's semantically the same, so surely Claude Fable 5.2 won't care?**

If a value changes, it counts. The Claude API's preserved-thinking check (also on Claude Fable 5.1, Mythos 5.1/5.2, Opus 5.5+, Sonnet 5.5+ and Haiku 5.5) requires the conversation before a replayed thinking block to match what produced it. Differences in `tool_use.input` values, tool-result text, image bytes and whitespace inside text are all edits. So is any other difference outside the ignored cases, such as key order, `cache_control` markers or tool order. An edit loses the reasoning after that point (`drop_block`) or fails the request (`error`).